# Symptom and cause: an untyped array in a Claude PHP SDK structured outputs schema

**Symptom.** A PHP model used for structured outputs, the feature that holds Claude's response to a JSON schema, has an `array` property whose schema is just `{"type":"array"}` with no `items` entry describing the elements.

**Cause.** The Claude PHP SDK infers schemas from native PHP 8 property types: `string` becomes `"string"`, `int` becomes `"integer"`, `float` becomes `"number"`, `bool` becomes `"boolean"`, and `array` becomes `"array"`. A class that implements `StructuredOutputModel` becomes a nested object. For arrays, `items` is added in one case only: the elements are a nested `StructuredOutputModel`, and the property declares that.

**Fix for arrays of objects.** Name the element class with the `#[Constrained]` attribute or with a docblock:

```php
use Anthropic\Lib\Attributes\Constrained;
use Anthropic\Lib\Concerns\StructuredOutputModelTrait;
use Anthropic\Lib\Contracts\StructuredOutputModel;

class Ingredient implements StructuredOutputModel
{
    use StructuredOutputModelTrait;

    public string $name;
    public float $grams;
}

class Recipe implements StructuredOutputModel
{
    use StructuredOutputModelTrait;

    #[Constrained(itemClass: Ingredient::class)]
    public array $ingredients;

    /** @var Ingredient[] */
    public array $garnishes;

    /** @var string[] */
    public array $tags;

    public ?int $ovenMinutes;
}
```

Both `$ingredients` and `$garnishes` now receive an `items` schema.

**What stays untyped.** `$tags` remains an unconstrained `{"type":"array"}`. Scalar arrays such as `string[]` and `int[]` get no `items` schema, even with the docblock.

**Related check.** In `Recipe`, only `$ovenMinutes` is optional, because `?int` is nullable. The three arrays are non-nullable, so the schema requires them.